**Q: Is server-side fallback something I opt into on a self-hosted Claude Managed Agents server? And does it work on Bedrock?**

It's already on if you use the `anthropic` provider, and the setting doesn't apply to `bedrock` or any other provider. `inference.model_fallback` (`CMA_INFERENCE__MODEL_FALLBACK`) is `anthropic` only and defaults to `true`. While it is on, model calls ask for server-side fallback by carrying a `fallbacks` field and this header:

```
anthropic-beta: server-side-fallback-2026-07-01
```

A proxy that you name in `ANTHROPIC_BASE_URL` might reject the field or the header. When the proxy answers with a `400` or a `422`, the server sends the call again without them. To stop asking for fallback, set the setting to `false`.